A quality lead's scorecard for an AI development tool has a single column: done or not done. She has seen runs marked done that skipped needed information or took far too long, and she wants a better scorecard.

Cresta treats finishing the task as only one bar when it evaluates Conductor, its agent builder on the Claude Agent SDK. The team scores build tasks along four dimensions, each answering a question. Outcome: "Did Conductor produce the requested, usable artifact?" Execution path: "Did it use the appropriate tools and required context?" Quality: "How does the result compare with a curated reference?" Resource use: "How much time and model usage did the task require?" Together these cover what Conductor produced, how it got there, and what it used along the way.